**What's in the Realize Plugin?**

The Realize Plugin in the Claude plugin marketplace includes the Realize MCP, which connects to mcp.realize.com, plus seven named components: accounts, campaigns, diagnose-tracking, discovery, manage-campaigns, optimize-campaign and realize-analyst. Each has its own job. The accounts component finds the `account_id`, campaigns lists and inspects campaigns, diagnose-tracking checks the Taboola Pixel, discovery looks up metadata such as audiences and time zones, manage-campaigns creates and updates objects, optimize-campaign diagnoses underperformance, and realize-analyst routes natural-language questions to the right Realize MCP tools.